The LeanData MCP, a Claude marketplace plugin, splits responsibility between the two systems it joins. As its listing describes the arrangement, Claude handles the reasoning, while LeanData applies the organization's own rules and permissions at every point. The listing puts it this way: "Claude does the reasoning, and LeanData enforces your rules and permissions throughout."